`choose-languages` is one of the skills in Translate Listings for Etsy, a plugin in the Claude marketplace. It shows which languages an Etsy shop has turned on, and it helps the seller choose which of the languages to translate into first. The skill is meant for three kinds of question from a seller: ones about Etsy languages, ones about selling abroad, and ones about where to start with translations.